Billing errors (status 402) have no dedicated class in the Claude TypeScript SDK, so code catches `Anthropic.APIError` and compares its `status`. The same class takes in error responses generally, error events in a stream, client timeouts, and pre-response connection failures, though not a stream whose connection drops. For finer handling, a connection failure before any response, client timeouts included, is caught by `Anthropic.APIConnectionError`. The case where the SDK simply stopped waiting has the narrowest class, `Anthropic.APIConnectionTimeoutError`.